**Outdated proxy copies, stale secrets, and mismatched keys**

Three things deserve a check when a Claude Code self-hosted runner exits at start: whether all copies of the self-hosted Agent Proxy are updated, whether the runner's starting secret is current, and whether the Agent Proxy key matches the environment. These checks apply to an error that names the Agent Proxy and contains `(HTTP 407)`. Your Anthropic account team is the next step if they don't resolve it. Don't follow the error's opt-out suggestion before weighing direct registration, which opens a path for sessions around the proxy.